# Comparison: calendars, calendar lists and settings in the Zoom Calendar API

Three groups of Zoom Calendar API operations begin with `/calendars` but act on different things. This comparison follows the endpoint inventory in the partner-built Zoom plugin in the anthropics/knowledge-work-plugins repository.

The **calendars** group works on a calendar itself. The **calendar list** group works on a user's own calendarList, which holds existing calendars. The **settings** group works on the calendar settings of the authenticated user.

| Action | calendars | calendar list | settings |
|---|---|---|---|
| List (GET) | not in this tag | `ListcalendarList` | `Listsettings` |
| Add (POST) | `Insertcalendar` | `InsertcalendarList` | not in this tag |
| Get one (GET) | `Getcalendar` | `GetcalendarList` | `Getsetting` |
| Update (PATCH) | `Patchcalendar` | `PatchcalendarList` | `Patchsetting` |
| Delete (DELETE) | `Deletecalendar` | `DeletecalendarList` | not in this tag |

The paths differ as follows:

```
/calendars
/calendars/{calId}
/calendars/users/{userIdentifier}/calendarList
/calendars/users/{userIdentifier}/calendarList/{calendarId}
/calendars/users/{userIdentifier}/settings
/calendars/users/{userIdentifier}/settings/{settingId}
```

Adding means something different in the first two groups. A POST to `/calendars` creates a new secondary calendar, whereas a POST to the calendarList path inserts a calendar that already exists into the user's list.

Deletion differs too. `Deletecalendar` on `/calendars/{calId}` deletes a calendar owned by a user, while `DeletecalendarList` removes an existing calendar from the user's own calendarList.

The path parameters also vary in name: `{calId}` identifies the calendar in the calendars group, `{calendarId}` does so in the calendar list group, and `{settingId}` picks one setting to read or patch.